**Uploading an archive does not unlock private plugin sources**

A marketplace can reference a plugin kept in a separate GitHub repository. During validation with the Claude Enterprise Plugins API, such an external GitHub source is read anonymously, and this is true for `validate_archive` as much as for `validate_repository`, which also reads the marketplace repository itself anonymously. A private source or private repository consequently appears in the report as not found. The report may also say that signing in to GitHub is necessary, using the code `marketplace_repo_sign_in_required`.